**Buying more than one Claude Enterprise plan**

An organization might want a second Claude Enterprise plan, for instance to serve a separate business unit. The team creation page, where a customer names a team to get started, is the path for new Team plans. For several Enterprise plans, the step to take is reaching out to the Sales team at Anthropic.